A localization engineer named Henrik wants each translation job to start a container, receive its instructions, do the work, and quit.

The Claude Agent SDK's ephemeral session pattern, one container per task, handles this with a one-shot entrypoint. The script reads the task from the `TASK_PROMPT` environment variable, calls the SDK with a 20-turn limit, and exits.

TypeScript (save as `.mts` or set `"type": "module"` in `package.json`):

```typescript
import { query } from "@anthropic-ai/claude-agent-sdk";

const prompt = process.env.TASK_PROMPT!;
for await (const message of query({ prompt, options: { maxTurns: 20 } })) {
  console.log(message);
}
```

Python:

```python
import asyncio
import os

from claude_agent_sdk import ClaudeAgentOptions, query


async def main():
    async for message in query(
        prompt=os.environ["TASK_PROMPT"],
        options=ClaudeAgentOptions(max_turns=20),
    ):
        print(message)


asyncio.run(main())
```

If a job hits the limit, `query()` raises an error after yielding its result message, so Henrik adds a try block when a clean exit matters.